**Q: Tana in Claude: which tools cover calendars and meetings?**

Five tools on Tana's listing in the Claude marketplace have names that deal with calendars, events and meetings:

- `listCalendars`
- `listEvents`
- `readEvent`
- `createEvent`
- `readFullTranscript`

Going by the names, the first two list calendars and events, `readEvent` reads an event, `createEvent` makes a new one, and `readFullTranscript` reads a complete transcript. They match how Tana describes itself: its listing says that Tana turns meetings into shipped work and structured knowledge, and it names meeting transcripts among the things a user can bring into any Claude conversation after connecting Tana to Claude.